A business unit that needs its own spend cap, its own connector settings, or tighter controls than the rest of the company does not need its own Claude Enterprise organization. Consider a company with five units, a single Anthropic contract, a single identity provider, and no requirement to keep any unit from the others' data. Even though one of its units is regulated, the company stays in one organization, the boundary enclosing its members, settings, and data. The stricter posture for that unit comes from groups, roles, and permissions.